**Q: I export my gateway variables in my terminal, not in a settings file. How do I clear "No LLM gateway" on a Claude Code background session, and what if respawning doesn't help?**

Use a terminal where the gateway variables (`ANTHROPIC_BASE_URL` and its API key or token) are exported. Change to the folder the error names and run the command it gives, for example:

```bash
cd ~/project
claude respawn abc12345
```

The session restarts from its saved conversation.

One condition applies. The gateway reaches the session only when Claude Code's supervisor for background sessions was itself started from a shell that exported the same gateway. If it wasn't, restart the supervisor from that terminal, then run the respawn command again.